**Q: What happens if I give inconsistent dates or skip something in the law-student cold-start interview?**

Both cases are handled in a re-read that comes before your profile is written. The cold-start-interview skill of the law-student plugin, in Anthropic's claude-for-legal repository, tells Claude to look for specifics that drifted between parts of the interview, such as professor names, class abbreviations and dates, and to confirm the final values with you. For skipped items, such as a class with no exam format captured or a bar jurisdiction mentioned with no target date, Claude is told to offer to fill them right away. The skill prefers that over leaving them for `--redo`, the flag that re-runs the interview later.